The August 25, 2026 announcement of the Bain & Company and Anthropic partnership reported a productivity result from Bain's client work. It said Bain had helped clients achieve productivity gains of 30% to 50%. The figure covers multiple client engagements of a particular kind: those involving complex legacy codebases that lacked existing architectural context.